**Q: Could someone show me real Python code for a tool that tells Claude the current date and time? I'm using the Claude API and would love an example that also handles bad input.**

Here is a tool function, a plain Python function that gets executed when Claude decides it needs the information:

```python
def get_current_datetime(date_format="%Y-%m-%d %H:%M:%S"):
    if not date_format:
        raise ValueError("date_format cannot be empty")
    return datetime.now().strftime(date_format)
```

It relies on Python's `datetime` module. `datetime.now()` gets the current time, and `strftime` formats it according to the `date_format` string. The `if not date_format` line is the input validation, and it raises a `ValueError` when the format is empty. To let Claude use the function, you then describe it with a JSON schema and integrate it into your chat system.